If Claude skips a tool that it should have called, or uses it the wrong way, the wording of the tool's definition deserves a look. In the Claude API, Claude leans heavily on one piece of text to work out when a tool is appropriate and how to operate it. A thin line such as "Sends email" covers neither point well. A fuller version spells out the action and the circumstances that call for it. That text goes in the tool's `description` field, which should be written in detail:

```json
"description": "Send an email to one recipient. Call this when the user asks to email someone and has given the message to send."
```